With a release coming up, an engineering manager faces a long list of possible security flaws in her team's code. She needs to know which ones to handle first so that they are repaired before customers get the software.

One option is Checkmarx One, a product from Checkmarx that Anthropic added to Claude Marketplace, its catalog of partner tools and services, in an announcement on November 4, 2026. Anthropic describes it as pairing two methods to find vulnerabilities in code: rules-based analysis and AI reasoning.

For the manager, the relevant part is what comes after detection. Checkmarx One helps teams prioritize their findings and fix them before code ships. It appears among the marketplace's products and agents for securing code and systems, and she can request to buy it from its listing.